The AI-powered customer service and support pilot in Anthropic's Enterprise AI Transformation Guide for Retail assigns routine customer inquiries to virtual assistants. The guide lists six kinds: order tracking and status, product information and sizing guidance, store locations and inventory availability, return policies and initiation, account management, and gift card inquiries. Complex issues are routed to human agents instead of being handled by the assistant.